**Briefing: the INC-2008 fixture in Anthropic's On-Call Kit**

*What the kit is.* The On-Call Kit, published on GitHub as anthropics/oncall-kit, puts Claude in a team's incident channel. When an alert fires, Claude investigates and posts a first-pass diagnosis with a link behind every claim, and a human decides what to do. The repository describes itself as a reference implementation that is not maintained and does not accept contributions.

*Where INC-2008 sits.* Among the repository's files is a test-fixture corpus of incident threads, kept under `test-fixtures/corpus/threads/`. The file `INC-2008.md` belongs to that corpus. Its heading dates it 2026-06-11 and labels it "FICTIONAL — test fixture."

*How to treat its contents.* Because of that label, the responder named in the thread (Priya Shah), the timestamps and the outcome are all made up. They should not be cited as a real incident or as a measured recovery time.

*What it models.* The thread walks through the handling of a `ci-failure-rate` alert in a continuous integration system. The responder begins by breaking the failure rate down per pipeline and setting it beside yesterday's numbers. She then looks at what changed recently, meaning the releases feed and merges touching `ci/` paths. After that she reads a single failure log from the log store in full instead of relying on its summary. With that done she states a root cause (in the story, a bumped shared fixture dependency breaking tests across repos), applies a fix by pinning the dependency, and marks the incident resolved when the metrics have returned to baseline.